# Briefing: Electron Meeting Embed in the Zoom Plugin

**What it is.** Electron Meeting Embed is a use case in the Zoom plugin, a Claude plugin that helps plan, build and debug Zoom integrations. Its purpose is narrow: it is the flow to use when Zoom meetings have to be embedded inside a desktop Electron application.

**Where it lives.** The plugin is partner-built and is published in the `anthropics/knowledge-work-plugins` GitHub repository. The use case sits under the plugin's general skill, at this path:

```
partner-built/zoom-plugin/skills/general/use-cases/electron-meeting-embed.md
```

**Which skills it draws on.** The use case defines a skill chain, which is an ordered sequence of the plugin's skills. The `meeting-sdk/electron` skill opens the chain, and `zoom-oauth` is second and last. No other skill appears in the chain.

**How its flow ends.** Electron Meeting Embed lays out a typical flow of five steps for an app that uses Zoom's Meeting SDK. The fifth and final step reads: "App leaves and performs explicit SDK cleanup." The flow therefore finishes only once the Electron app has both left the meeting and cleaned up the SDK explicitly. A developer reviewing an Electron integration against this use case would look for both actions at the end of the meeting's lifecycle.

**What it points to.** Three references accompany the use case: Electron Meeting SDK Skill, Lifecycle Workflow, and Deprecated and Contradictions.